**What exactly goes into and comes out of MCP's `server/discover` call?**

SEP-2575 (a Model Context Protocol proposal created 2025-06-18, now a historical record superseded in authority by the current specification) defined both shapes in TypeScript:

```ts
export interface DiscoverRequest extends Request {
  method: "server/discover";
  params?: {};
}

export interface DiscoverResult extends Result {
  supportedVersions: string[];
  capabilities: ServerCapabilities;
  serverInfo: Implementation;
  instructions?: string;
}
```

The request names the method, and its `params` are declared empty and optional. In the result, `supportedVersions` lists the protocol versions the server handles, and the client should pick one of them for later requests. `capabilities` details what the server can do, `serverInfo` describes the server software, and `instructions` is an optional string that a server may leave out.